Revenue can rise 12% entirely because of one product, such as a summer bundle up USD 9,800, while every other product stays flat or declines. In that case "the headline is real; the breadth isn't," and calling the growth engine healthy hides the fragility. Testing whether the increase holds once the biggest mover is taken out is a check that Anthropic's growth-pulse skill, part of the small-business plugin, asks Claude to run every time.